**Briefing: What A1 Lane Bundles and Which Extra Services It Connects**

**Purpose.** Social posts and videos are the subject of A1 Lane, a plugin whose page in the Claude marketplace is claude.com/marketplace/plugins/a1-lane. It covers three steps, which are drafting, scheduling and publishing. Every destination that a post goes to comes with a delivery receipt, according to the plugin's listing.

**Contents.** A1 Lane packages workflow skills and slash commands together with an MCP (Model Context Protocol) server. That server is the hosted A1 Lane MCP server.

**Additional connections.** After its main list of supported social networks and messaging services, the listing names four more that the plugin "also connects" for posting from AI. Three of the four carry a one-word label in parentheses.

| Service | Label in the listing |
|---|---|
| DEV | unofficial |
| Slack | limited |
| Tumblr | none |
| Pixelfed | limited |

The two labels are not spread evenly across this group. DEV is the only one of the four connections called unofficial, Slack and Pixelfed share the "limited" marking, and Tumblr alone is named without a qualifier. Someone who wants to post from AI to both Tumblr and Slack through A1 Lane is therefore using one unlabeled connection and one that the listing calls limited.